**Smallest valid tool entry for file editing with the Claude API?**

Two fields:

```json
{"type": "text_editor_20250728", "name": "str_replace_based_edit_tool"}
```

This is Anthropic's text editor tool, and it is schema-less: the input schema is built into the model and cannot be modified, so do not pass an `input_schema`. You may add the optional `max_characters` field, which caps the output of the `view` command, the one that returns file contents or a directory listing. The value here is only an example:

```json
{"type": "text_editor_20250728", "name": "str_replace_based_edit_tool", "max_characters": 8000}
```

Declaring the tool performs no edits. Claude returns `tool_use` blocks, and your code carries them out after verifying that each untrusted `path` stays inside your project root.